**When swapping the model name isn't enough**

Moving to a recommended replacement model can break a Messages API integration that writes the start of Claude's reply in a last `assistant` message, a technique called prefill. The replacements recommended for two models don't accept it, so the request has to be redesigned around an alternative such as a system prompt instruction. Those two models are Claude Sonnet 4.5, already retired on Anthropic-operated platforms, and Claude Opus 4.5, deprecated on the same platforms. On a partner-operated platform, the partner's own retirement schedule applies.